# Briefing for reviewers of a shopping agent's prompt assembly

**Scope.** This briefing covers code that builds the static system text and the tool list of a shopping agent based on Anthropic's `anthropics/commerce-agents` reference packages, following the commerce-prompt-caching skill in the commerce-builder plugin.

**Fields to watch.** In `ShoppingAgentConfig` (`shopping_agent/config.py`), seven fields are prompt bytes, meaning that they render into the static text or the tool list. Three are `domain_rules`, `domain_search_notes` and `enable_disclosures`. The other four are the system switches `enable_cart`, `enable_orders`, `enable_policies` and `enable_fulfillment`.

**Patterns to reject.** The skill lists three construction mistakes that break a cache hit:

- A flag read per request to decide which entries `tools[]` contains. The flag is to be read once, at construction.
- Static text or a tool list rebuilt inside the turn. Both are built in the constructor.
- An unsorted set or dict iterated into prompt text or into a schema.

**Tests to require.** The skill expects a deployment's tests to carry the three checks that the repository makes. The byte comparison is in `tests/test_role_registries.py`, which builds each role's prompt and tools twice, inspects the cache marks and shows that non-prompt settings alter nothing. Request assembly is covered by `commerce-common/tests/test_prompt_assembly.py`: block builders, the context clock, the rolling marker that is placed on the newest persisted message, and the skip cases for that marker. Loop behavior is covered by `tests/test_turn_loop.py`, which holds both turn loops to the same blocks, the same marker and a clean history.